A new assistant professor has blocked out a week to turn a pile of planning notes into something he can show his department, and he wants an order of work. Skill 8 (Integration and Synthesis), the final individual skill of scientific-problem-selection in the Bio-Research plugin from anthropics/knowledge-work-plugins, lays out a workflow in four phases. Phase 1 gathers the outputs of the earlier skills. Phase 2 creates a narrative arc, the story structure of the project. Phase 3 prepares communication formats: a short presentation, a written summary and a spoken pitch. Phase 4 writes the integration document, a complete project plan that brings all the skills together. The later phases draw on the collected documents; the narrative, for example, pulls its framing from Skill 1 and its decision points from Skill 5.